**`/semgrep-plugin:setup_semgrep_plugin`**

`/semgrep-plugin:setup_semgrep_plugin` is the setup command of the Semgrep plugin for Claude Code, a plugin that scans code for security vulnerabilities as Claude writes it. The user runs the command after installing the plugin. It serves two purposes: configuring Semgrep and authenticating the user's account.

```
/semgrep-plugin:setup_semgrep_plugin
```

Once this setup is complete, the plugin works automatically.